**Which HashiCorp Vault secrets engine does self-hosted Claude Managed Agents write to? Ours lives at `kv`.**

It uses a KV version 2 secrets engine, at the path in `secret_store.mount`. The default path is `secret`, so you need to override it:

```yaml
secret_store:
  type: hashicorp_vault
  address: https://vault.example.com
  prefix: agents/
  mount: kv
  token_file: /run/vault/token
```

`address` is required and is Vault's `https://` URL. `prefix`, the start of each secret's name, is required too and must end in `/`. The `token_file` line is the login method, and the server needs exactly one of `token_file`, `kubernetes`, or `approle`.

Two optional settings cover special cases. `secret_store.ca_cert_file` is the path of a PEM file holding the certificate authority that signed Vault's certificate. `secret_store.namespace` names the Vault Enterprise namespace that contains both the mount and the login method.